**Who to contact about removing Claude Enterprise seats**

An organization that wants fewer seats needs to know which kind of Claude Enterprise plan it has, self-serve or sales-assisted, because the process depends on it. Discussing the change with an account manager is the path for adjustments to the seat allocation, seat removal included, when the plan is a sales-assisted Enterprise plan.